A small veterinary-supply retailer runs a tightly packed Kubernetes cluster and wants claude.ai users to reach its internal inventory MCP server. The operations engineer is budgeting capacity and has counted two extra pods, since that is what a colleague saw running elsewhere.

For a Claude Enterprise MCP tunnel, the count to plan for is three. Two pods of the tunnel stack run, and a rollout adds one more. Each pod requests 1 CPU and 1 GiB of memory, so the cluster needs room for 3 CPUs and 3 GiB of requests in total.

The deployment also calls for these tools:

* `kubectl`
* Helm 3.19 or later
* cosign 3 or later, which checks the release signatures
* OpenSSL 3

An older Helm or cosign must be updated to those versions before the install.